# Code review: an auto-commit step built on `claude -p`

A teammate submitted this step, which asks Claude Code in non-interactive mode (`-p`) to commit staged work:

```bash
claude -p "Look at my staged changes and create an appropriate commit" \
  --permission-mode acceptEdits \
  --allowedTools "Bash(git commit*)"
```

**Comment 1: put a space before the asterisk.** `--allowedTools` lists what Claude may use without a permission prompt, and its entries follow permission rule syntax. As written, `Bash(git commit*)` also matches `git commit-tree`. The form `Bash(git commit *)` matches `git commit` with or without arguments, which is what this step intends.

**Comment 2: `acceptEdits` grants something the task doesn't call for.** That permission mode lets Claude write files without a prompt and auto-approves common filesystem commands such as `mkdir`, `touch`, `mv`, and `cp`, while the actions that no mode auto-approves remain restricted. It can't stand in for the commit rule either: apart from the read-only command set, other shell commands and network requests need an `--allowedTools` entry or a `permissions.allow` rule under `acceptEdits`.

**Comment 3: no rule is missing for the diff.** Another reviewer asked whether Claude can see the staged changes. It can, because `git diff --staged` is a read-only command that Claude runs without a rule. The `git commit` rule is the only one required.

Suggested version:

```bash
claude -p "Look at my staged changes and create an appropriate commit" \
  --allowedTools "Bash(git commit *)"
```